**Q: I'm mapping Claude Compliance API project details into my own schema. Which basic descriptive fields are there, and which organization field should I store?**

The `ProjectRetrieveResponse` object includes these descriptive fields, among others:

- `name`: the project name.
- `description`: the project description.
- `instructions`: the project's custom instructions or prompt.
- `attachments_count`: the number of attachments within the project.
- `created_at`: the creation timestamp, as a date-time.
- `href`: a URL to view the project in claude.ai, or null.
- `organization_uuid`: the UUID of the organization that the project belongs to.

For the organization, store `organization_uuid`. The response also has `organization_id`, an organization identifier in tagged ID form, but that field is deprecated. Allow for a null in your `href` column.